**How do I get Claude to quit monitoring a pull request?**

There are two ways to stop Claude Code auto-fix, the feature that has Claude respond to CI failures and review comments on a PR. The first uses the interface: open the cloud session at claude.ai/code, find the pull request in the session's **Changes** card, open the pull request's **⋯** menu, and turn off **Auto-fix**. The second is to tell Claude in plain language to stop watching the PR. Either one ends the monitoring, so use whichever is closer to hand.